**Letting Claude enter text on a desktop from TypeScript**

Text entry takes two pieces in the beta computer toolset of Anthropic's TypeScript SDK. One is an approval callback, `confirm`, which the constructor demands from any driver that implements `type`, `key` or `hold_key` and has not disabled them through `configs`. The other is the method that sends `input.text` to your desktop wrapper. Although the tool is called `type`, the TypeScript method to override on `BetaAbstractComputerToolset20260801` is `type_`.

```typescript
// The type tool is spelled type_ in TypeScript.
protected override async type_(ctx: BetaToolsetCallContext, input: BetaComputerTypeInput): Promise<void> {
  await this.display.type(input.text);
}
```